Token consumption for a meeting-notes product doubled around noon, and the developer on duty wants a request-by-request view. Were the calls larger than usual? Which model served them? The product uses Claude Platform on AWS, Anthropic's Claude API accessed through an AWS account.

The **Logs** page of the Claude Console answers this kind of question. It shows per-request metadata such as time, model, workspace (the container a request targets), token counts, and status. The page requires the Admin role, so the developer must select **Admin** when signing in from the AWS Console, or ask a colleague who can.

Log entries do not include prompts or responses. The developer can spot which noon requests carried large token counts, but cannot read on this page which meeting transcript was sent or what Claude wrote back.